A math tutor runs lessons in a web app and shares her screen, jumping from a worksheet to a graphing tab and back. The developer of the app wants to log each moment she switches what she is showing.

The Zoom Video SDK for Web has an event for this. According to the events reference in the Zoom plugin, a partner-built Claude plugin in the anthropics/knowledge-work-plugins repository on GitHub, `share-content-change` fires when the sharer switches windows or tabs. Its payload holds a single field, `userId`, which is a number.

```typescript
client.on('share-content-change', (payload: {
  userId: number;
}) => {
  console.log('Shared content switched', payload.userId);
});
```

The handler is registered with `client.on`, and `client.off` with the same event name and handler unregisters it.